**Responding on time when a flagged message can't be read**

Failing to read a flagged message through the Safety Cases API doesn't remove the need to respond. Whether your investigation ends up relying on a Transcript found in a Case bucket or on logs you keep yourself, the deadline is unchanged: respond to the Safety Case within its 7 days. Plan the fallback investigation so that it fits inside that window.